A new hire inherits the instructions that decide which specialist handles each customer message. Several teams have added lines over time, and some of those lines disagree. She wants to see what an audit should catch in a prompt like this.

The answer key of the support-desk example in anthropics/single-agent-loop-kit, set at the made-up Tamberwick Home, calls its router prompt a "Frankenprompt" because teams added rules that contradict each other. The orders team says to call orders before shipping, while the shipping team says to route delivery questions to shipping first. The returns team's rule sends a mixed request to returns even when it also needs something else.

The key lists a related finding that an audit should notice: three teams wrap `get_order` in `app/tools.py`.